A chief operating officer at a consulting firm notices that her most experienced people spend their days compiling reports. Before funding an automation project, she wants numbers from a comparable company, including how long it took to get anything live.

JAKALA, the Milan-based data and AI company, offers one reference point in Anthropic's case study. With Claude, JAKALA redirected about 70% of senior team time from data assembly, reporting, and other systematic work to higher-judgment client work. Overall team productivity rose by about 30%, and senior strategists now spend the majority of their time on strategic and advisory work. Deployment also sped up: JAKALA's first production agent took about a quarter to go from design to live client deployment, while new agents now ship into client environments in weeks.